**Test requests for a new skill in Claude Desktop (Claude for Government)**

Test requests are sample prompts that Claude suggests when it writes a skill from a project in Claude Desktop connected to Claude for Government. To use one, start a new conversation outside the project and send it. Then look for the skill's name in the steps of the reply, expanding the steps if they are collapsed. If the name is absent, make the skill's description more specific and try again.